# Questions and Answers on Search Visibility Checks in `/seo-audit`

**What is `/seo-audit`?**
It is a skill in Anthropic's marketing plugin, kept in the GitHub repository anthropics/knowledge-work-plugins, that instructs Claude to audit a website's search engine optimization.

**How many technical areas does it evaluate?**
There are eight, all treated as foundations affecting crawlability and rankings: page speed, mobile-friendliness, structured data, crawlability, broken links, HTTPS, Core Web Vitals signals, and indexation.

**How do the crawlability and indexation checks differ?**
Crawlability covers robots.txt configuration, whether an XML sitemap exists and is accurate, canonical tags, and noindex/nofollow usage. Indexation covers pages that should be indexed but may not be, plus duplicate content risks.

**What counts as a broken link problem?**
Both internal and external 404s count, and so do redirect chains.

**What does the HTTPS check include?**
It looks at whether the connection is secure and whether there are mixed content issues.

**On what basis are Core Web Vitals judged?**
The skill calls them signals. The LCP, FID/INP, and CLS indicators are based on observable page behavior.

**Which schema markup types does it consider?**
The structured data check seeks opportunities for FAQ, HowTo, Product, Article, Organization, and Breadcrumb markup.

**Does it look at how sites appear in search results?**
Yes, in the competitor comparison step. SERP stands for search engine results page, and SERP feature ownership means which competitor shows up in featured snippets, People Also Ask, image packs, or knowledge panels.